A team whose application injects custom tokens, or relies on a proxy with authentication skipped, can't reproduce that arrangement from the command line on Claude Models on Google Cloud (Anthropic managed). Those choices, along with passing a credentials object, exist in the SDK client and not in the `ant` CLI. Whenever `ant` uses this offering, Google's Application Default Credentials are its sole source for the access token.